**The session ID sits one level down**

Looking for the session ID on a claimed work item in the Python SDK for self-hosted Claude Managed Agents (beta)? It is nested at `work.data.id`. The top-level `work.id` is a different value, the work ID. A launcher fills `ANTHROPIC_SESSION_ID` from the first and `ANTHROPIC_WORK_ID` from the second. It fills `ANTHROPIC_WORK_SECRET` from `work.secret or ""`, and that secret is never to be logged. The poller yields these objects as `BetaSelfHostedWork`:

```python
from anthropic.types.beta.environments import BetaSelfHostedWork

async def launch_container(work: BetaSelfHostedWork) -> None:
    print(f"claimed session {work.data.id}")
```